A log-alerting script for a greenhouse climate assistant pages its developer whenever a container prints a warning. Lately it fires on lines about the size of UDP receive buffers, and the developer has started restarting containers by hand each time.

Those lines come from cloudflared, the component of an MCP tunnel on Claude Platform (research preview) that connects outward to the tunnel edge. A cloudflared warning about UDP receive buffer sizes is a tuning hint for QUIC, a transport protocol that runs over UDP. It is not an error, so it doesn't explain a failure and the alert can skip it.

When the tunnel really won't connect, the same cloudflared logs are still the first place to check, but for different causes: a missing, expired, or miscopied `TUNNEL_TOKEN`, or a firewall blocking outbound TCP/UDP on port 7844 to the tunnel edge.